**The shape of a data controls response**

When the Claude API's beta Update Google-Managed Project Data Controls endpoint succeeds, it answers with HTTP 200 and one object describing a Google Cloud project's key and bucket settings for Claude on Google Cloud's Agent Platform. The object identifies itself with `"type": "google_managed_project_data_controls"` and has five top-level fields: `cmek`, `project_number`, `storage`, `type` and `updated_at`.

A sample response looks like this:

```json
{
  "cmek": {
    "retired_keys": [
      {
        "expires_at": "2019-12-27T18:11:19.117Z",
        "external_key_id": "ekey_01SDCCSbTxrXDpWc1phhtcfK",
        "region": "us"
      }
    ],
    "type": "disabled"
  },
  "project_number": "123456789012",
  "storage": {
    "retired_buckets": [
      {
        "bucket_name": "bucket_name",
        "expires_at": "2019-12-27T18:11:19.117Z",
        "project_number": "project_number",
        "region": "us"
      }
    ],
    "type": "disabled"
  },
  "type": "google_managed_project_data_controls",
  "updated_at": "2019-12-27T18:11:19.117Z"
}
```

The two nested objects mirror each other. The `cmek` object, for the customer-managed encryption key control, carries its own `type` (here `"disabled"`) and a `retired_keys` array. Each entry in that array has an `expires_at`, an `external_key_id` beginning with `ekey_`, and a `region` code such as `"us"`.

The `storage` object, for the customer-owned storage control, also has a `type` (again `"disabled"` in this sample) and a `retired_buckets` array. Its entries name four things: `bucket_name`, `expires_at`, `project_number` and `region`.

Value formats matter when reading the object. The top-level `project_number` arrives as a quoted string, `"123456789012"`, even though it consists of digits. Both `updated_at` and every `expires_at` are timestamp strings written like `"2019-12-27T18:11:19.117Z"`. The word `type` appears at two levels: at the top it names the kind of object, and inside `cmek` or `storage` it shows the state of that control.